# How to register the Entra application for Claude Desktop's Microsoft 365 connector

The Microsoft 365 connector in Claude for Government is set up in two parts. An administrator first registers an application in the agency's Microsoft Entra ID tenant. An organization owner or tenant administrator then enters its details on the **Microsoft 365** card on the Config page. These steps cover the first part.

1. In the Microsoft Entra admin center, open **App registrations** and select **+ New registration**. For **Supported account types**, pick **Single tenant only - {your organization}**, which older portals label **Accounts in this organizational directory only (Single tenant)**. Leave **Redirect URI** empty and select **Register**.
2. On **Authentication**, add three redirect URIs under **Mobile and desktop applications**. Use the Windows, UWP, and Console card, not the iOS/macOS card and not **Web**. Substitute the **Application (client) ID** for `APPLICATION_CLIENT_ID`.

```text
http://localhost
ms-appx-web://Microsoft.AAD.BrokerPlugin/APPLICATION_CLIENT_ID
msauth.com.anthropic.claudefordesktop://auth
```

3. On the same page, set **Allow public client flows** to **Yes** and save. Claude Desktop is a public client with no client secret, and leaving this off makes brokered sign-in on managed devices fail with `AADSTS7000218`. The setting also permits the device-code sign-in flow, which attackers can abuse for phishing.
4. Under **API permissions**, add Microsoft Graph **Delegated permissions**: `User.Read` (under **User**), `offline_access` (under **OpenId permissions**), and everything you plan to select under **Access** on the Config page. The connector requests the first two at every sign-in, whatever **Access** contains. Select **Grant admin consent for {your tenant name}** and confirm.
5. From **Overview**, copy the **Application (client) ID** and the **Directory (tenant) ID**. The person filling in the Config page needs both, along with which Microsoft cloud the tenant is in.